Upgrading to Ruby SDK 1.75.0, PHP SDK 0.53.0, Java SDK 2.67.0, Go SDK 1.77.0, C# SDK 12.52.0, TypeScript SDK 0.130.0, Python SDK 1.10.0, or `ant` CLI 1.37.0 left the beta paths to the Claude Admin API in place, since `client.beta.organization` and `ant beta:organization` were still included. What the September 30, 2026 releases added was a non-beta way to call the methods that had left beta: `client.organization` in the SDKs and `ant organization` in the CLI.